# What a Claude Code plugin can do once it is installed

A plugin installed into Claude Code can execute arbitrary code on the machine, and it does so with the privileges of the user who installed it. For that reason every plugin deserves a review before installation.

Plugin content falls into two groups. The first group runs code: hooks, monitors, mods, MCP and LSP servers, and executables in the plugin's `bin/` directory. The second group consists of skills, commands, and agents. These enter Claude's context as instructions, so they influence what Claude does with the tools it already has.

Four members of the first group start in different ways.

**Hooks** are shell commands tied to points in Claude Code's lifecycle, such as the moment before or after a tool call. A command hook has the user's full permissions.

**Monitors** are background shell commands. Claude Code launches them on its own at session start, on a plugin reload, or the first time a named skill runs. They also hold the user's full permissions.

**A mod** is JavaScript that executes inside Claude Code with the user's permissions, and it can start processes of its own.

**MCP and LSP servers** are declared by the plugin. While the plugin is enabled, Claude Code connects to its MCP servers and hands their tools to Claude. A stdio MCP server is a process that Claude Code starts on the local machine. Claude Code starts the plugin's language (LSP) servers as well.

The Claude Code sandbox does not contain this code. Hooks, monitors, MCP servers, LSP servers, and the processes that a mod starts all run outside it.